`/telegram:access` is the skill command for access and delivery settings in the Telegram plugin for Claude Code. Run with no arguments, it prints the current state: policy, allowlist, pending pairings and enabled groups. Run as `/telegram:access set <key> <value>`, it sets one of five config keys: `ackReaction`, `replyToMode`, `textChunkLimit`, `chunkMode` or `mentionPatterns`.

```
/telegram:access
/telegram:access set ackReaction 👀
```